**Q: Which legal workflows did Anthropic actually build with Claude?**

Anthropic described four of them in December 2025. Over several months and a lot of experimentation, its legal team turned some of its biggest pain points into these repeatable workflows:

- **Marketing review**, a self-service tool for checking content before it goes to lawyers.
- **Contract redlining**, which compares contract versions and recommends language.
- **Outside business activity review**, the conflict-of-interest check for employees who want to consult or join a nonprofit board.
- **Privacy impact assessments**, drafted from a folder of earlier assessments.